**`BotDelegate::onSessionJoin()`: reading session details**

`onSessionJoin()` is the session-join callback in the Zoom plugin's Linux Video SDK example. It calls `getSessionInfo()` on `video_sdk_obj`, the global `IZoomVideoSDK*` object, to obtain an `IZoomVideoSDKSession*`. After a null check it prints the session name and session ID. Next it fetches the local user with `getMyself()` and, if that pointer is valid, prints the user's name and whether the user is host.

```cpp
IZoomVideoSDKSession* session = video_sdk_obj->getSessionInfo();
if (session) {
    printf("  Session Name: %s\n", session->getSessionName());
    printf("  Session ID: %s\n", session->getSessionID());

    // Get myself
    IZoomVideoSDKUser* myself = session->getMyself();
    if (myself) {
        printf("  My Name: %s\n", myself->getUserName());
        printf("  Is Host: %s\n", myself->isHost() ? "Yes" : "No");
    }
}
```